Field technicians use a tablet app to ask Claude about a thick equipment manual. Their follow-up questions come ten or fifteen minutes apart and start slowly, and at busy times the company also runs up against its API rate limit.

Both symptoms point to the 1-hour duration of Claude prompt caching, the feature that lets the API resume from a stored prompt prefix. It is a good choice when latency is important and follow-up prompts might arrive after more than 5 minutes, which is the default lifetime. It also improves rate limit utilization, because cache hits (requests that find their prefix stored) are not deducted against the rate limit. The longer duration has an additional cost. In the Messages API request, the block holding the manual gets this marker:

```json
"cache_control": {"type": "ephemeral", "ttl": "1h"}
```